**Reloading the page during a long answer**

A user asks a grant-proposal editor for a full rewrite, gets bored, and refreshes the browser. On load, the app resubmits the unanswered message against the same previous reply, and the backend logs a 400.

The editor keeps its conversation in a message thread (Claude API beta, `message-threads-2026-08-12` header), and the code is `thread_continue_in_flight`. It means that a continue request from this response `id` hasn't finished yet, and usually that request is the client's own earlier attempt, as it is here. There are two ways forward. The backend can let the original request complete, show that answer, and use its response `id` as the next `previous_message_id`. Alternatively, it can replay by posting the full conversation, `system`, and `tools` with `"thread": {"type": "create"}`. The rejected duplicate never reached the model and used no tokens.